CLAUDE.md, the contributor guide in anthropics/anthropic-sdk-csharp, makes matching the other SDKs the default for anything cross-SDK in the Anthropic C# SDK. It lists environment variable and option names, header semantics and credential precedence. It also covers client-side policies, such as the non-streaming `max_tokens`/timeout guard, and helper shapes, such as aggregation returning the non-streaming `Message` type.